**`TeamClock` and `clock_line`**

`TeamClock(budget=None)`, from the Python Claude Cookbook recipe "Multi-agent teams under latency pressure and budgets", records `time.monotonic()` when created. Its `note()` method calls `clock_line(elapsed, budget)`, the only place where the agents' clock line is rendered, returning `[elapsed 192s]` or `[elapsed 192s / 600s]`. Whole seconds keep both numbers in one unit, so time left is one subtraction. The brackets merely set the line apart from preceding text.

```python
class TeamClock:
    def __init__(self, budget: float | None = None):
        self.start = time.monotonic()
        self.budget = budget

    @property
    def elapsed(self) -> float:
        return time.monotonic() - self.start

    def note(self) -> str:
        return clock_line(self.elapsed, self.budget)
```